Running one pass of his eval, the developer of a trivia-question generator sees Claude score slightly lower at its highest setting than at its lowest. He suspects a bug in his harness.

The result can be ordinary noise. The setting is effort, and quality along the effort axis is only weakly monotone. In one measured Claude model family, high effort scored below low effort on single-run screens. The difference was a tie within the measured ~±6 noise band, yet the high notch cost 1.7× the tokens.

For this reason the staircase walk, a monotone search through a grid of model tiers and effort notches, never relies on quality rising with effort. It uses two steadier patterns: cost rises with effort within a tier, and quality rises with tier at fixed effort. He should read his gap against his own eval's noise.